Two lawyers compare notes on the same contract-review tool. One, working in-house, is never asked which case a document belongs to, while the other is asked before a review starts. The difference follows from a setting that the vendor-agreement-review skill in Anthropic's commercial-legal plugin (repository anthropics/claude-for-legal) checks: `## Matter workspaces` in the practice-level CLAUDE.md. When `Enabled` is `✗`, the default for in-house users, skills use practice-level context and the matter machinery is invisible. When workspaces are enabled and no matter is active, Claude is to ask: "Which matter is this for?" The user can answer by switching to a matter, where the slug is its short identifier:

```
/commercial-legal:matter-workspace switch <slug>
```

Alternatively, the user can say `practice-level`.